**An approval handler that filters too narrowly**

Approval logic that inspects only custom tool events can overlook calls that need a decision. In Claude Managed Agents with async tools turned on at session creation, a request for approval may come on a tool-use event of any kind. The client should decide, allow or deny, as soon as it reads such an event, because the session can stay `running` and an idle might never follow. The marker to test for is therefore the field value, `evaluated_permission` equal to `ask`, and not the `agent.custom_tool_use` event type alone.